A machine-learning student has written his training settings as plain Python numbers and is unsure what to call them or how to hand them to Amazon Bedrock. The Claude Cookbook's August 2024 tutorial on finetuning Claude 3 Haiku sets three hyperparameters: `epochCount`, `batchSize` and `learningRateMultiplier`. Its example values are 5, 4 and 1.0 respectively.

They go in the `hyperParameters` argument of `create_model_customization_job`, the `boto3` method that launches a finetuning job, and each is passed as a string. The tutorial keeps numeric variables and converts them with f-strings, producing a dictionary like this one:

```python
epoch_count = 5
batch_size = 4
learning_rate_multiplier = 1.0

hyper_parameters = {
    "epochCount": f"{epoch_count}",
    "batchSize": f"{batch_size}",
    "learningRateMultiplier": f"{learning_rate_multiplier}",
}
```

The student passes that dictionary as `hyperParameters=hyper_parameters` when he creates the job.